**Pinning one OpenSSH installation for Claude Desktop**

An administrator who wants Claude Desktop to run a particular `ssh` program, instead of the first one on each user's `PATH`, can give the app that program's location. The location has to be an absolute path, and the app has to be version 1.46388.1 or later. On Windows, confirm beforehand that the client is one that can be named. The setting that holds the path is `sshClientPath`.